**GA4 and Search Console compared in Windsor.ai for Web Analytics**

Google Analytics 4 (GA4) and Google Search Console each have a dedicated skill in the Windsor.ai for Web Analytics plugin for Claude, and the two answer different questions. The `google-analytics-4` skill analyzes a user's GA4 website or app analytics through Windsor.ai. The `google-search-console` skill analyzes the site's organic Google Search performance.

| | GA4 | Search Console |
|---|---|---|
| Skill | `google-analytics-4` | `google-search-console` |
| Metrics the skill covers | sessions, users, new users, engagement, conversions/key events | clicks, impressions, CTR, average position |
| Breakdowns named in the plugin's listing | channel, landing page | query, page |

The plugin's marketplace listing also names revenue among the GA4 figures that it reports by channel and landing page. CTR stands for click-through rate.

Two of the plugin's commands line up with these sets of metrics. `/seo-report` produces an organic search report from Google Search Console, showing top queries and pages, movers, and pages with high impressions and low CTR. `/traffic-report` shows website traffic by channel for the last 30 days against the 30 days before, measured in sessions, users, engaged sessions and key events.

A site owner who wants to know how each channel's key events compare with the previous 30 days would run `/traffic-report`. One who wants to find pages that appear often in search results but draw few clicks would run `/seo-report`.